To give a teacher plan and three tier sheets the same content no matter which format they end up in, the material is first written down once in a single complete file. That file settles what goes into each document and leaves page appearance undecided. Every output path then builds from it. Anthropic's `k12-lesson-differentiation` skill, which adapts an existing K-12 lesson for below, at and above grade level, names this baseline `differentiation.json`.